**`CLAUDE_RUNNER_REPO_REF` can be empty in a `checkout` hook**

`CLAUDE_RUNNER_REPO_REF` is a variable that the `checkout` lifecycle hook receives in a Claude Code self-hosted environment, and it doesn't always hold a value. The `checkout` hook is the operator's way of handling repository clones on a runner. When a session resumes, the hook also runs for any repository that was added mid-session, and for that repository the variable is empty. Write the hook so that it handles the empty case. Self-hosted environments are in public beta on Team and Enterprise plans.